The threat model in Claude Security is where each project keeps context that the code itself can't show. You can tell Claude how the code is deployed, who can reach it, and which risks you have already accepted. Claude uses the threat model to decide what to flag and how to rate each finding. Claude Security is available in beta for users on Enterprise plans.